December 14, 2026 is the deadline for moving or downloading projects held at claude.ai/design. On that date the site, which is the standalone version of Claude Design, shuts down, according to Anthropic's changelog entry of December 1, 2026. The entry put it this way: "The standalone site at claude.ai/design will close on December 14, so move or download your projects before then."